**Q: How do I figure out which methods a Zoom Meeting SDK listener class on Windows must implement?**

The Virtual Method Implementation Guide in the partner-built Zoom plugin, part of Anthropic's `knowledge-work-plugins` repository, describes three ways. You can grep the SDK headers for `= 0`, the marker of a pure virtual (required) method. You can read the compiler errors, which name any method you forgot. Or you can open the interface header file and look manually for methods marked `= 0`, as in this abbreviated example from the guide:

```cpp
class IAuthServiceEvent {
public:
    virtual ~IAuthServiceEvent() {}
    virtual void onAuthenticationReturn(AuthResult ret) = 0;  // <-- REQUIRED (= 0)
    virtual void onLogout() = 0;  // <-- REQUIRED (= 0)
};
```